Greta is a release manager at a travel-booking site. After each release someone has to check that the build is healthy, and reader complaints about the help pages sit in a queue until a developer has time.

Anthropic reported patterns for both problems among early users of API routines in Claude Code. An API routine, part of the research preview launched on April 14, 2026, is an automation triggered by a POST to its own endpoint. In deploy verification, the CD pipeline posts after each deploy; Claude runs smoke checks against the new build, scans error logs for regressions and posts a go/no-go to the release channel. In feedback resolution, a docs feedback widget or internal dashboard posts the report; Claude opens a session against the repo with the issue in context and drafts the change. Greta's post-release check fits the first pattern and her complaint queue fits the second.